**I signed in to Claude Science on my laptop with the same account as my desktop, and all my projects are gone! I thought they synced?**

They don't sync, and they aren't gone. By design, the Claude Science desktop app keeps your work on the computer where it's installed, so each computer starts with its own projects. Projects from another computer don't appear on this one, and your earlier projects are still on your desktop machine. The app stores data locally in `~/.claude-science` on macOS and Linux, or `%USERPROFILE%\.claude-science` on Windows.

The standalone app has closed and Claude Science is now in Claude. Saved work isn't deleted when access ends, and you can add it to Claude at claude.ai/move-claude-science.